The Data Analyst plugin in anthropics/knowledge-work-plugins gives its best experience, according to its README, when a data warehouse MCP server is connected. An MCP server here is the connection that gives Claude direct access to the data. Snowflake, Databricks, BigQuery or any SQL-compatible database are the examples given. Once connected, Claude can query the warehouse directly, explore schemas and table metadata, run analyses end-to-end without copy-pasting, and iterate on queries based on results.